**Three chores with one answer**

Hana runs a small publishing team and codes its internal Claude assistant on the side. She has three items on her list. Editors want suggestions to appear as they type a manuscript's name. They want the manuscript's text included with their question so that they can stop pasting it. They also want to browse the available files.

All three come down to getting data into her app, which is the purpose of resources in the Model Context Protocol (MCP). Resources are data that application code fetches and uses on its own schedule. Common uses match her list closely:

- populating autocomplete options in the UI
- adding context to messages before sending them to Claude
- displaying lists of available documents or files

Hana exposes the manuscripts as resources on her MCP server, and her app fetches them for each of these jobs.